**Who decides how server-provided context appears in an MCP application**

Two AI applications connected to the same Model Context Protocol (MCP) server can present its read-only data in completely different ways, one through a picker with previews and the other through an existing file browser. Neither violates the protocol, because MCP does not mandate a specific interface for discovering this data. Retrieval, processing and presentation are all left to the application. The server feature that works this way is called resources, and its control model is described as application-driven.